**Someone told me a Claude file ID gets used up once a message references it. True? I want independent answers about one PDF.**

No, a Files API `file_id` is reusable across separate Messages API calls. Files persist until you delete them or until an optional expiry passes, so a single upload can serve one request per question. With the Python SDK:

```python
uploaded = client.files.upload(
    file=("contract.pdf", open("contract.pdf", "rb"), "application/pdf"),
)

for question in ["What is the termination clause?", "Summarize the payment schedule."]:
    response = client.messages.create(
        model="claude-opus-5-6",
        max_tokens=16000,
        messages=[{
            "role": "user",
            "content": [
                {"type": "text", "text": question},
                {"type": "document", "source": {"type": "file", "file_id": uploaded.id}}
            ]
        }],
    )
```

The upload sits outside the loop and runs once. File content used in messages is still billed as input tokens, and a message that references an expired file fails.